**Q: What should I have ready before starting a trademark triage with the claude-for-legal `/clearance` skill?**

The skill, part of Anthropic's ip-legal plugin, does intake once, in a single batch of five questions:

1. **Proposed mark:** exact spelling, any stylization, and whether it is a word mark, logo or both.
2. **Goods or services:** what is actually sold or offered under the mark.
3. **Classes:** the Nice (international) classes. If you don't know them, Claude is told to suggest likely ones and confirm them with you before searching.
4. **Jurisdictions:** US, EU, UK, Madrid or specific countries, defaulting to `Registered in` from your practice profile.
5. **Appearance in use:** taglines, adjacent product names, trade dress or design elements.

Claude is told to wait for your answers before going on.